Omitting a file, repeating one, or pointing outside the skill's directory all break the rules for a Model Context Protocol server that enumerates a skill's files. `SKILL.md` is not exempt: it needs its own item, at the same URI as the skill entry, with its own digest and size. These MUST-level conditions apply to the array form of `resources` in the Skills Extension defined by SEP-2640 (Final status, created 2026-04-23).